Karen is the Primary Owner of her nonprofit's Claude Team organization. She turned on the setting that lets members download their own chats, and her colleagues confirm they see the button. In her own personal settings there is still nothing, and she thinks the change didn't apply to her.

Nothing is broken. Primary Owners of a Claude Team or Enterprise organization don't see the "Export data" button in their personal settings.

Their path is different and broader. A Primary Owner exports the data of the whole organization, from Organization settings > Data and privacy. That's where Karen should go, while the members she enabled keep using "Export data" under Settings > Privacy for their own chats.